The `enabled` setting on `web_fetch` and `web_search` controls whether a Claude Managed Agents agent has those two web tools. It should be true in one case only: the job, as it has been described, needs the web. A broad or open-ended assignment does not meet that test, so both tools remain disabled for it, and the user is told how to switch them on.